**Setting up live English transcription of Zoom RTMS audio with Deepgram**

To turn Zoom RTMS audio into punctuated English text as it arrives, the Zoom plugin's example takes two setup steps with Deepgram. It reads `process.env.DEEPGRAM_API_KEY` and passes that key to `createClient`, imported from `@deepgram/sdk`. Then, inside the webhook handler for an RTMS start event, it requests model `"nova-2"`, language `"en"`, `smart_format: true` and `punctuate: true`, and the method that receives those options is `deepgram.listen.live`.

```javascript
const deepgram = createClient(process.env.DEEPGRAM_API_KEY);
const connection = deepgram.listen.live({ model: "nova-2", language: "en", smart_format: true, punctuate: true });
```